Before a board meeting, a chief financial officer wants a yes-or-no answer: do the company's crypto books tie out? In a TRES Finance Ledger Reconciliation report, the answer sits on the Summary tab. That tab has 12 attribute rows, and the playbook of the `tres-report-analyzer` skill in the TRES Finance plugin for Claude Code tells Claude to read all of them. The key row is **Check**. If the Running check and the Historical check are both zero, the organization is fully reconciled; one zero alone does not meet that condition. From this tab the playbook has Claude report three things: the total Running Fiat closing balance, the total Historical Fiat closing balance, and whether the check passes.